# Troubleshooting: a Cowork scheduled task skipped a web page

**Applies to:** scheduled Cowork tasks that run on your computer, in the latest version of Claude Desktop. Cloud tasks and earlier versions can differ, and not every account has the fetch prompt. If your organization deploys Claude Desktop with its own model provider, your admin's setup decides fetches instead.

**Symptom:** The task ran on time, but Claude left out a page that you expected it to read. No prompt appeared, although you were sitting at the computer.

**Cause:** A run that starts on its schedule has no way to ask you about a link. When a link needs approval, Claude doesn't fetch it and continues without the page. The exception is a task that runs in **Skip all approvals** mode.

**Fix:** Add the page's full address to the task's prompt, meaning the task's own instructions. In **Manual** mode, Claude fetches links in that prompt without asking. Claude can also write or edit the prompt for you, so review its links every time it does.

**To see the prompt yourself:** Start the task with **Run now**, since Claude can ask in a run started that way. It can also ask in any run once you have replied in it.

**About the other modes:** **Skip all approvals** lets Claude fetch any link with no prompt, which is much broader than listing one address. **Auto** mode sends each fetch through an automatic check that can block it or ask you. Leaving either mode partway through a task can make Claude ask again about links that it could fetch earlier, including ones you typed.